**Choosing a parser by how complex the settings are**

Simple fields in a Claude Code plugin's settings file, like a boolean or a short string, are best read with `sed` and `grep`, according to plugin-dev's plugin-settings parsing guide. Complex structures are the case where the guide points to a real YAML parser with better support for lists and objects. The cost it names is an additional dependency that has to be installed and might be missing on some systems. The tool it recommends for that case is `yq`.